**I'm writing my own Messages API loop for Claude's async tools. What does it have to cover before I can call it complete?**

It has four jobs. It answers a slow call immediately with a running result while the work continues in the background. It holds a `wait` call, meaning it leaves that call unanswered until a running call finishes or a time limit passes. It sends late results, the final outputs of calls that were already answered as running. And it ends every call that it stops. Beyond those four, it keeps going when Claude ends its turn with a call still running. You write this against the API yourself because the SDK's tool runner doesn't support async tools. Anthropic's Python tutorial builds such a loop on `claude-opus-5-6`.